Devon, a freelance web developer, has a sticky note of slash commands copied from conference talks and coworkers. On a new client's setup, he types them one by one to see which respond, and he can't tell a typo from a missing feature.

Claude Code has a direct answer to this guessing: the `/help` command shows what is actually available in the current session.

```
> /help
```

The check matters because availability can differ between setups. Sandboxing, remote control, scheduled cloud jobs and voice are off by default, and an organization's policy may disable them. A command or flag that returns "not available" has likely not been enabled by the admin for that workspace. When Devon is in doubt on a client's machine, he runs `/help` first and works from what it shows.